**Q: I've used Claude Code for a long time, and my habit with any credentials problem is to hit `/login` straight away. Today at work it says `Not logged in · Run /status for details`. Any reason not to do the usual?**

Yes: run `/status` first. Logging in to another account with `/login` replaces your Enterprise Admin Console sign-in, so a reflexive login can swap out the sign-in you had. The same order applies to three Claude Code messages:

- `Not logged in · Run /status for details`
- `Run /status for details · API Error`
- `no usable credential — see detail`

For any of them, `/status` comes before `/login`.